**Q: Am I right that no model judges whether clinical-note-extract's citations are real, and that it's a plain text match?**

You are. Validation in the clinical-note-extract skill (anthropics/healthcare) runs in the calling session, the one that launched the extraction, and it is deterministic, with no model judgment involved. The span check looks at every non-null field and confirms that its `span`, the passage the worker cited for the value, appears verbatim in that note's source text. The result is attached to the field as `span_verified`. After the span check, the same step runs each field's own `check`, if the schema defines one.